A support engineer at a healthcare scheduling startup gets a bug report that mentions one particular release of an in-house add-on. She wants to look up that release alone, and later she also wants a quick way to see the most recent one.

Both needs are covered by Get Plugin Version, one of the Claude API's organization endpoints for Plugins:

```
GET /v1/organizations/plugins/{plugin_id}/versions/{version}
```

Here `{plugin_id}` identifies the Plugin and `{version}` identifies which version to return. Get Plugin Version retrieves a single version of the Plugin by that version's ID, which answers the bug report. The same endpoint can also return the Plugin's newest version, so it serves her second question as well.